**Two Slack URLs, two builders**

`https://mcp.slack.com/mcp` and `https://slack.com/api/oauth.v2.access` both appear when Java code adds a Slack OAuth credential to a vault, the MCP credential store of Claude Managed Agents (beta). The first is the MCP server and goes in `mcpServerUrl`. The second is the OAuth token endpoint and goes in `tokenEndpoint`, inside the refresh settings.

```java
BetaManagedAgentsMcpOAuthCreateParams.builder()
    .mcpServerUrl("https://mcp.slack.com/mcp")
    .accessToken("xoxp-...")
    .expiresAt(OffsetDateTime.parse("2026-04-15T00:00:00Z"))
    .refresh(BetaManagedAgentsMcpOAuthRefreshParams.builder()
        .tokenEndpoint("https://slack.com/api/oauth.v2.access")
        .clientId("1234567890.0987654321")
        .scope("channels:read chat:write")
        .refreshToken("xoxe-1-...")
        .clientSecretPostTokenEndpointAuth("abc123...")
        .build())
    .build();
```